Whatever system the `custom-connector` skill in Claude for Manufacturing manages to reach, it maps the result onto the consolidated dataset schema. That schema comes from another skill in the plugin, `data-consolidate`, and the mapping target is the contract file `shared/contracts/consolidated-dataset.md`, which the skill references as `../../shared/contracts/consolidated-dataset.md`. Because everything lands in that one schema, no downstream skill has to change when a new system is connected.